# Design Note: Governing and Measuring CLAUDE.md

**Context.** A team adopting Claude Code has to decide where the agent's working instructions live and how to tell whether they help. The knowledge in question has usually sat on wikis or in individual memories. CLAUDE.md replaces that arrangement with a file the agent reads, which the entire team maintains and updates each time a mistake is made.

**Decision.** CLAUDE.md is committed to Git at the repo root. One version serves everyone, and a change to it passes through review as a code change would.

**Governance consequences.** Because the file is under version control, the instructions guiding the agent can be both reviewed and audited. Three mechanisms support this:

1. The team's conventions are applied by way of the file.
2. Each edit is recorded in Git history.
3. Code owners sign off on edits during PR review.

**Measurement.** Two indicators show whether CLAUDE.md is doing its job.

| Type | What is measured | Related record |
|---|---|---|
| Leading | How often Claude repeats a mistake that CLAUDE.md should have caught | Corrections and changes to the file, tracked in Git history |
| Lagging | Time to first merged PR for a new member of the team | PR history |

The leading measure concerns the agent, and the lagging measure concerns people joining the team. The supporting records for both are the Git and PR histories.